**Decision guide: when a product-legal practice profile seems wrong**

The practice profile is the configuration file that the `cold-start-interview` skill writes for the product-legal plugin in Anthropic's claude-for-legal repository. These questions help locate a problem in it.

**Does a skill's output feel off?** The note that Claude gives at the end of the interview says the cause is usually a position in the profile that needs tuning. Check the output itself, since the note says it will identify the position.

**Does a calibration entry carry an UNTESTED flag?** The flag reads:

```
[UNTESTED — this issue hasn't come up in the seed reviews, calibration is a guess]
```

Seed reviews are the past launch reviews that Claude read during setup. The skill has Claude apply this flag because a team that has never blocked an issue may simply never have met it, so the absence of a block does not show that the issue is fine.

**Could the setup have hit a known failure mode?** The skill lists three for Claude to avoid: inventing a review framework the team doesn't use, mistaking "we've never blocked this" for "this is fine," and reading PRDs (product requirements documents) instead of launch review docs.

**Is the trouble limited to one part of the profile?** The closing note offers two routes. One is to edit the config file directly at `~/.claude/plugins/config/claude-for-legal/product-legal/CLAUDE.md`. The other is to re-interview only that part, naming it in place of `<section>`:

```
/cold-start-interview --redo <section>
```